A game designer who scripts levels in her editor on a Windows laptop wants the editor's assistant to reach her studio's chat. She cannot find where such a connection is added.

The Slack plugin's README gives Cursor users two routes to the Slack MCP server, Slack's hosted server for agent access. One is the Add to Cursor button. The other is manual:

1. Open **Cursor → Settings → Cursor Settings**, or press `Ctrl+,` on Windows/Linux (`Cmd+,` on macOS).
2. Click the **MCP** tab.
3. Add this configuration and save it:

```json
{
  "mcpServers": {
    "slack": {
      "url": "https://mcp.slack.com/mcp",
      "auth": {
        "CLIENT_ID": "3660753192626.8903469228982"
      }
    }
  }
}
```

4. Click the connect button that appears to authenticate into the Slack workspace.

Her studio's Slack administrator must approve MCP integration before the feature can be used.